A plant with no systems connected can still get a nonconformance report (NCR) written, using only a finding pasted into the conversation and a drawing uploaded alongside it. Even the inspection export is optional. Without one, the inspector's reported measurements and the finding as described become the basis for the write-up. That is how `ncr-writeup`, the NCR skill in Claude for Manufacturing, is designed to degrade.